When the numbers in a teaser or CIM (confidential information memorandum) look inconsistent or incomplete, Claude is supposed to say so explicitly while screening the deal. Red flags get similar treatment: Claude should state them directly rather than bury its concerns. These directions come from Anthropic's deal-screening skill, found in the private-equity vertical plugin of the GitHub repository anthropics/financial-services.